**Q: What URL lists a Managed Agents session's events on Google Cloud, Anthropic managed? Do I put a region in the hostname like on AWS?**

The hostname has no region; it is `claude.googleapis.com`. For the List Events endpoint of the Claude Managed Agents beta on Google Cloud (Anthropic managed), send a GET request to:

```
https://claude.googleapis.com/v1/projects/$ANTHROPIC_GOOGLE_CLOUD_PROJECT/locations/global/workspaces/$ANTHROPIC_GOOGLE_CLOUD_WORKSPACE_ID/invoke/v1/sessions/$SESSION_ID/events
```

Read the path in two parts. The first part names your Google Cloud project, the `global` location and your workspace ID. Then comes `/invoke`, followed by the normal API path, `/v1/sessions/{session_id}/events`. As a result, `/v1` appears twice in the URL, once before `projects` and once before `sessions`. The request also sends `anthropic-version: 2026-10-21`, `anthropic-beta: managed-agents-2026-04-01` and a Google access token as the bearer token.